To find out which prompts (predefined sets of user and assistant messages) a server offers, an MCP (Model Context Protocol) client written in Python asks its session for the full set and passes back only the array stored in `result.prompts`. The call needs no arguments, and both the session method and the client method that wraps it are named `list_prompts`:

```python
async def list_prompts(self) -> list[types.Prompt]:
    result = await self.session().list_prompts()
    return result.prompts
```